Audit trails, data verification, transparent assumptions and future updates are the four reasons given for commenting every typed-in number in a comparable company spreadsheet. A comment either names the exact origin, such as "FactSet consensus estimate as of 2024-10-02", or justifies an estimate, such as "Assumed 15% EBITDA margin based on peer median, company does not disclose". Where possible, the cell also links to the SEC filing, data provider page or report. This rule for all hard-coded inputs belongs to the comps-analysis skill that Anthropic publishes in the market-researcher plugin of its financial-services repository.